**Which certificate choice leaves setup idle?**

An operator who wants to rerun setup on a Claude Enterprise MCP tunnel should look at the install's certificate option first, because one option means that setup never runs. It's also the option that deploying with `kubectl apply` demands, so those installs always fall into this group. On research preview tunnels, this guidance assumes release 3.0.0 or newer. The option in question is your own server certificate.